**Q: Only our engineering channels should have GitLab through Claude Tag. How do I avoid switching it on for the whole company?**

The first GitLab token added from the **Claude's connectors** tab turns on in every workspace and channel once saved, so use one of three narrower routes:

- Add GitLab from a bundle's page, under **What's in it**. It then applies only to the channels that bundle covers.
- Connect it from the page of one workspace or one channel, which adds it for that place.
- Restrict it on GitLab's page in the Claude Tag settings so that only some channels use it.

For several engineering channels already covered by one bundle, the first route fits.